An IT administrator at a university has three tickets about three organization-owned Plugins. One must go back to an older build, one has a newer build that was stored but never reached staff, and one should stay as it is while developers keep uploading.

One endpoint of the Claude Plugins API handles all three: Update Plugin, `POST /v1/organizations/plugins/{plugin_id}`. The result depends on the version passed as `served_version_id`:

- An earlier version rolls the Plugin back.
- A later version starts serving a version that was stored without being served.
- The version already served is pinned, with no change to what members get.

Each use pins the served version, which cannot currently be undone through the API or in claude.ai. A version from claude.ai might still change what is served. The API is limited to Claude Enterprise organizations without HIPAA readiness enabled.